Months after launch, a team adds `accounts.example.com` and wonders whether it must verify ownership again. If `example.com` was already proven for its Sign in with Claude app, which is a beta service, it doesn't. In the Claude Console, a proven domain includes every subdomain beneath it, and that status is never lost. One caution still applies to a live app: moving the homepage to a different hostname, even a subdomain, limits sign-in to test users until Anthropic approves the change.